**How provenance labels reach a policy redraft**

Source tags record where a piece of rule text came from, for example `[Federal Register]` or `[user provided]`, and `[verify]` flags mark items that came from model knowledge or an unverified origin. In the regulatory-legal plugin of Anthropic's claude-for-legal GitHub repository, these markers arrive from `policy-diff`, which analyzes gaps requirement by requirement, and from `gap-surfacer`, which holds the gap tracker. Claude is told to keep both kinds of marker in the marked-up draft by the skill that consumes those inputs, `/policy-redraft`.